Getting a deck out of Claude with text and shapes that can still be edited, instead of slides flattened into images, is a feature claimed in the Claude marketplace listing of a presentation plugin. The deck can be exported and downloaded either as a .pptx PowerPoint file or as a PDF. The plugin making that claim is Brightdeck, also known as A.I. Slides by Brightdeck.